If Claude Desktop enters third-party (3P) mode and displays a configuration error, one cause to check is a misspelt backend name pushed through a machine-wide MDM profile, because such a value still asks for third-party mode. The same mistake in Windows policy under `HKCU` or in the local configuration file behaves differently: the app acts as though no value had been given. In both cases the key to correct is `inferenceProvider`, whose valid values include `bedrock`, `vertex` and `gateway`.